Global, US, and EU are the three regions that Anthropic's changelog named on November 10, 2026, when it told users of Claude Code on Google Cloud that they had a new speed option. The model it named for those regions was Claude Fable 5.2. The feature announced that day was fast mode in Claude Code, newly supported on Google Cloud.